The Deals group in Anthropic's Sales plugin contains these skills among others:

- `close-plan` writes a business case and mutual action plan: why buy, why now, and the dated path to signature.
- `handle-objection` works through an objection or competitive threat with responses and proof points from the seller's own history.
- `competitive-intelligence` gives the play against a named competitor in a deal, plus win/loss patterns and battlecards across the book.
- `update-opportunity` updates stage, close date, next steps, amount or forecast category, with a before and after.